**Sign-up from your connector: what it is and how it reaches users**

Sign-up from your connector is part of signing in with Claude, a feature of Claude Platform. When a person adds your connector in Claude, a dialog box offers them **Continue with Claude**. The dialog box is off for your listing by default. You have to ask Anthropic to turn it on, and Anthropic reviews the connector first.

Signing in with Claude is a Beta Service. That means it is prerelease software, provided under your agreement with Anthropic (such as the Commercial Terms of Service) and the Service Specific Terms. Its endpoints, parameters, and behavior can change while the beta lasts, and it might not be suitable for production use.

Before launch, the dialog box can be seen on the connector's test page on claude.ai. That page displays it every time you click **Connect** or **Test again**, and using the page doesn't start a review. The test page should come first, because once Anthropic turns on the dialog box, there is no way to restrict it to testers.

Both the on switch and the off switch belong to Anthropic. After the connector's status in the Claude Console becomes **Live**, the dialog box reaches your users within about 2 hours. To turn it off, you contact Anthropic support, and that change takes about 2 hours as well. A problem found after launch can therefore stay visible to users for roughly that long, while the same problem found on the test page affects only the tester.